**Bag-of-words models, human review and Claude**

Bag-of-words models and simple pattern matching are traditional ML approaches to content moderation, and they often have difficulty capturing the tone, intent and context of content. Human moderation systems excel at semantic meaning but need time to review what users post. Claude addresses both needs at once, pairing semantic understanding with the ability to deliver moderation decisions quickly.